**Many tasks came back guessed or "blocked"**

Several parallel tasks returning with bad assumptions, workarounds for access they lacked, or a "blocked" status usually share a single cause. In a Claude Code project, the public beta feature where Claude coordinates work across threads from one conversation, that cause tends to be a hole in the project's setup. The first step is triage rather than repair. Have Claude list every open thread with its assignment, its assumptions or unreachable resources, and whatever it's waiting on. Claude goes through the threads and posts its answer in the project conversation. Projects are offered on Pro, Max, Ultra, Team, and Enterprise plans.